**Questions admins ask before requesting MCP tunnels for Claude Enterprise**

*What do members gain?*
They can use the organization's private Model Context Protocol (MCP) servers from claude.ai. An MCP tunnel allows such a server to be added as a custom connector.

*Will our API applications reach the server through the same tunnel?*
No. Reaching that server from the Messages API or from Claude Managed Agents takes a separate MCP tunnel, set up on Claude Platform.

*Is there a switch in claude.ai that enables the feature?*
There isn't one for any role. Anthropic enables MCP tunnels one organization at a time, and asking your Anthropic account team is the only route to access.

*What goes in the request?*
Include your organization ID, which appears under **Organization settings > Organization and access**.

*Could we be ineligible?*
The Enterprise plan is required, and certain compliance configurations exclude tunnels even on that plan.

*How will we know that access has arrived?*
An Owner will see **Tunnels** in **Organization settings**. For MCP tunnels, "Owner" covers members who hold either the Owner role or the Primary Owner role.

*We already see a Tunnels page. Are we done?*
Not if your organization took part in the claude.ai research preview. Those organizations have the page already, and they still have to ask for access before upgrading. Open a tunnel's page to check. It is a research preview tunnel if it carries a **Beta** badge, shows **Beta token**, or lacks a **Connect tokens** section.